**Q: Our finance lead keeps asking what Claude Code costs us and whether it pays off. Has Anthropic put out anything on that for teams on Google Cloud?**

Yes. "How to control costs and show ROI for Claude Code on Google Cloud" is a technical webinar on claude.com, available on demand. It starts from the premise that teams running Claude Code at scale eventually get the same two questions: "What is this costing us, and are the results worth the investment?" The webinar sets out to show how to answer both, the cost and the return on investment (ROI). Its featured speakers are Roy Arsan, who works in Applied AI at Anthropic, and Ivan Nardini, a Developer Relations Engineer (AI/ML) at Google Cloud.